**DirectoryAdded hook event**

`DirectoryAdded` is a Claude Code hook event that runs after a working directory joins a session already in progress. Two actions trigger it: you run the `/add-dir` command, or an SDK client sends the `register_repo_root` control request. Its purpose is to prepare the newly added repository, for example by installing that repository's dependencies. A directory passed at startup with the `--add-dir` flag doesn't trigger it.